**What `client.files.list()` returns on its first call**

Called with no arguments, `client.files.list()` in the Claude Python SDK fetches page one of the files uploaded through the Claude Files API. The order is newest first, so the latest upload leads the results.

```python
import anthropic

client = anthropic.Anthropic()
files = client.files.list()
print(files)
```

The underlying endpoint is paginated and returns 20 files per page by default. For the pages after the first, the SDK offers auto-pagination helpers.